**Q: Is the 300k-output batch feature Opus-only? That's what I remember hearing.**

It covers more than Opus. On the Message Batches API, the beta header `output-300k-2026-03-24` enables up to 300k output tokens on nine models:

- **Opus:** Claude Opus 4.6, Opus 4.7, Opus 4.8, Opus 5 and Opus 5.5
- **Sonnet:** Claude Sonnet 4.6, Sonnet 5 and Sonnet 5.5
- **Haiku:** Claude Haiku 5.5

Two conditions come with it. The feature is a beta that requires the header, and it belongs to the Message Batches API, so synchronous Messages API calls keep their ordinary max output, such as 128K tokens on Claude Haiku 5.5. Check your exact version number against the list: Claude Haiku 4.5, for instance, is absent.